**Controlling how much work Claude puts into responses**

The amount of work that Claude invests in its responses during a Claude Agent SDK session is called the effort level. It is configured in the options object passed at session start, separately from the `model` option that picks the model. The field is named `effort`, one word that stays unchanged whether the agent is written in Python or in TypeScript.